An upgrade of a Claude Enterprise MCP tunnel calls for the same manual signature check as the first install. Neither Helm nor Argo CD nor Docker performs it for you, so checking before every install or upgrade is your step. The signatures to look for are on the Helm chart and on both images, `tunnel-gateway` and `tunnel-client`, and they come from Anthropic's release workflow.